Camila, a graduate student in computational biology, moves between two models during the day. She wants one effort level on the model she uses for analysis code and a different one on the model she uses for small edits, and she would rather not reset it after every switch.

Claude Code 2.1.251 changed the `/effort` command to save the default effort level per model. Each model keeps its own setting when the user switches.

Camila sets a level once on each model. With the first model active, she runs:

```
/effort
```

She picks a level, switches to the second model with `/model`, and runs `/effort` again. From then on, switching between the two leaves each saved default in place.